**Q: Years of OIDC work here. Before I read further on Claude account login, is this plain OAuth with a homegrown profile step, or real OpenID Connect?**

It's OpenID Connect. Signing in with Claude, currently in beta, is built on Claude Platform OAuth, and Anthropic fills the role of OpenID provider. Every sign-in runs as an OIDC authorization code flow with Proof Key for Code Exchange (PKCE). In practice your app sends the user to Claude, gets a code back, and exchanges that code for a signed ID token. Because this is a Beta Service, Anthropic can change endpoints, parameters, and behavior during the beta.